**Q: I'm torn between an agent that reviews pull requests and one that digs into our cloud bill. Which of them works out of the box in the Agent SDK workshop?**

Neither does. In Anthropic's Agent SDK workshop (anthropics/agent-sdk-workshop), both ideas need a tool that the existing library lacks.

The Code reviewer idea needs `get_pr_diff`, backed by the GitHub API. The Spend analyzer idea needs `get_cloud_costs`, backed by a service such as AWS Cost Explorer or GCP Billing. Whichever you choose, adding that tool is part of the work. Two other workshop ideas are in the same position: Alerting sentry needs `send_notification`, and Data quality monitor needs `run_query`.